Some piano students are hitting 400 errors mid-lesson in a practice-coaching app on Claude Fable 5.2. The developer has traced them to code that alters earlier messages, but the repair will take several days.

The `prefix_mismatch_behavior` setting decides what happens when a `thinking` block fails the prefix check, meaning the `system` prompt, `tools` or messages before it have changed. Its default, `"error"`, rejects the request. Setting it to `"drop_block"` discards the affected blocks and lets the lesson continue without that reasoning. That value needs the `thinking-binding-controls-2026-08-01` beta header.

`"drop_block"` is a stopgap for the days of the repair, because dropping blocks can raise output tokens. After the fix ships, the app returns to `"error"`, the right production value when a mismatch can only mean a bug in the code.